**Spreadsheets I get from Claude look pretty plain. Is that just the best it can do?**

No, Claude can produce much more polished spreadsheets, but it needs explicit prompting that design matters alongside functionality. A bare request like "Create a spreadsheet" might default to basic formatting.

Name the elements you want: custom typography, specific color palettes, color-coded priorities, clean section headers, and tight visual hierarchy. Claude Academy's kitchen renovation prompt shows the approach. It asks for Garamond headers and Inter body text, for the design style's color palette to be incorporated into the workbook, and for "gallery-level design quality."